Tying Salesforce outcomes to sales rep activity, whether by account or by contact, depends on what counts as pipeline, won and "touched." Those three definitions are therefore agreed with the user before any counting starts in `roi-attribution`, a skill of the Common Room plugin for Claude. The plugin's README says the skill "labels correlation honestly." Accounts that it attributes can be saved as a segment, and Salesforce opportunities must be mapped into Common Room for it to work.